**Q: Isn't Assembled Assist basically another bot for deflecting easy tickets so that humans never see them?**

No. In Anthropic's case study of Assembled, which builds Assist on Claude, co-founder John Wang set the company apart from that approach. He said many new players oversimplify support: "They throw AI agents in the mix and think that will solve everything." Instead of deflecting low-value, low-complexity work, Wang said, Assembled has focused on systems that better resolve "so-called Tier 2+ complexity issues," which he defined as issues that require analysis, actions and empathy. In his account, some of these issues can be automated end-to-end, while others involve "giving human agents AI superpowers."